**Doubled braces when building JSON in f-strings**

Writing `{{` and `}}` in place of single curly braces is required wherever JSON text is assembled inside a Python f-string in Anthropic's riv2025-long-horizon-coding-agent-demo repository. Brace escaping has already produced bugs in this archived Long-Horizon Coding Agent Demo, according to its onboarding guide, which urges care with edits. The file where this JSON construction occurs, and which the warning concerns, is `bedrock_entrypoint.py`.